Default values in Model Context Protocol elicitation requests, where a tool asks the user to supply information on demand, were once limited to boolean fields described by BooleanSchema. Text, number and enum fields had no equivalent. The change that brought defaults to those remaining primitive types, namely StringSchema, NumberSchema and EnumSchema, is the MCP proposal SEP-1034. It was created on 2025-07-22 and has Final status. Later protocol changes are not reflected in it, so binding rules come from the current specification and its changelog.